A construction project manager keeps restricted bid documents in one SharePoint folder alongside site photos, text notes, and a zip archive. Claude refuses to open the bids, yet it moves the entire folder when asked.

Both behaviors fit sensitivity label blocking, in beta for Claude Enterprise plans, which refuses content carrying chosen Microsoft Purview labels. The Microsoft 365 connector checks Word, Excel, and PowerPoint files, PDFs, and MP4 videos. It doesn't check other file types such as text files, images, archives, and email messages saved as files. When Claude moves, copies, or deletes a folder, the files inside aren't checked either.

Email has a related limit. Attachments such as images, text files, attached emails, and cloud links are covered only by the email's own label. When the manager mails a site photo, the message itself needs a blocked label for the photo to be covered.